**What does `evaluated_permission == "ask"` mean on a Claude Managed Agents tool event, and when would I see it?**

It means the call is paused until your client decides. On an `agent.tool_use` or `agent.mcp_tool_use` event in the session's stream, the value `"ask"` appears in two situations: the tool is under the `always_ask` permission policy, or it is under the `auto` policy and no determination was made for that call. An agent configured with `auto` therefore still needs a branch for paused calls. In Python, the check looks like this:

```python
if (event.type == "agent.tool_use" or event.type == "agent.mcp_tool_use") and event.evaluated_permission == "ask":
    ...  # send a user.tool_confirmation event
```

Answer with a `user.tool_confirmation` event whose `result` is `"allow"` or `"deny"`. If nobody is watching the run, answer `"deny"`.